**Direct REST versus the Canva MCP tools in canva-creator**

The canva-creator skill in Anthropic's small-business plugin documents two ways to reach Canva: calling the Canva Connect API directly over REST, or using the MCP tools of Cowork's Canva connector.

**Connection.** Direct calls use `https://api.canva.com/rest/v1` and an OAuth 2.0 Bearer token. The scopes needed are `design:content:read`, `design:content:write`, `asset:read`, `asset:write` and, for Enterprise only, `brandtemplate:content:read`. With the connector, Claude calls named MCP tools in place of those endpoints.

**Uploading an image.** Over REST this takes three steps. `POST /asset-uploads`, sent with `name_base64` (the filename in base64) and `types`, returns a job ID and a presigned `upload_url`. A `PUT` to that URL carries the raw bytes. Polling `GET /asset-uploads/{job_id}` until `status == "success"` then yields `asset.id`. The limit is 100 MB, and the supported types are `image/jpeg`, `image/png` and `image/webp`. The MCP equivalent, `upload-asset-from-url`, accepts one URL per call and returns an `asset_id`.

**Getting a lasting preview link.** The REST route is `POST /exports` with a `design_id` and a `format` object such as `{ "type": "png", "export_quality": "regular", "pages": [1] }`. After `GET /exports/{job_id}` reports `status == "success"`, the first entry, `urls[0]`, becomes the preview link and the HubSpot attachment URL. The MCP equivalent is `export-design`.

The skill's reference summarizes the four MCP tools this way:

| MCP tool | What it returns |
|---|---|
| `export-design` | Permanent download URL, safe to embed |
| `get-design-thumbnail` | Page thumbnail URL, more stable than the autofill response but not permanent |
| `get-design` | Metadata only: title, owner, page count, thumbnail |
| `upload-asset-from-url` | `asset_id`, one URL per call |